Spotting Claude API keys that have sat idle for a long time takes a last-use date and a way to order keys by it. Both arrived on December 4, 2024, when sorting by any column was added along with a **Last used at** column and a companion **Cost** column. These additions were made to the API keys page of the Developer Console.